**Worked example: pricing a job with Fast mode for Claude Fable 5.2**

Suppose a developer plans to run a job on Claude Fable 5.2 using Fast mode, which Anthropic describes as the same model with a faster setup, so that quality doesn't change. If Anthropic's claim holds, the developer can expect the usual Claude Fable 5.2 quality and can focus the estimate on cost.

Fast mode has two rates, each quoted per million tokens (tokens are the units used to count text going into and coming out of the model):

| Token type | Fast mode price per million tokens |
|---|---|
| Input | $16 |
| Output | $80 |

For illustration, assume that the job sends 2 million input tokens and receives half a million output tokens.

- Input: 2 × $16 = $32
- Output: 0.5 × $80 = $40
- Total: $72

An output token costs five times as much as an input token at these rates, which is why the smaller output volume accounts for the larger share of this total.

To run the job through the API, the developer sets the following on the Messages API request:

```
speed: "fast"
```

A person working in Claude Code takes a different route and runs `/fast` while using Fable 5.2. That command route calls for Claude Code 2.1.321 or later.